`client.messages.with_streaming_response.create(...)` belongs in a `with` statement. In the Anthropic Python SDK, `.with_streaming_response` gives your code the job of streaming the HTTP response body, and the context manager is required so that the response is reliably closed. Inside the block you can read headers and then consume the body, for example line by line with `iter_lines()`.

```python
with client.messages.with_streaming_response.create(
    max_tokens=1024,
    messages=[{"role": "user", "content": "Hello, Claude"}],
    model="claude-opus-5-6",
) as response:
    print(response.headers.get("request-id"))

    for line in response.iter_lines():
        print(line)
```